A secret-rotation job can stop working on a Claude Tag Bundle credential that the same code originally created. Rotation replaces the stored secret through an update, and the Claude Tag API (beta, limited to Claude Enterprise organizations) refuses updates to certain credentials. A change made in claude.ai can move an API-added credential into that group. To confirm the cause, fetch the credential and see whether `read_only` is now `true`.